**Q: A colleague told me the Bio-Research plugin has a single function that runs the whole DestVI workflow. Is that so, and what arguments does it take?**

Your colleague is right. The spatial transcriptomics reference in the plugin's scvi-tools skill (anthropics/knowledge-work-plugins) defines `deconvolve_spatial`, a complete pipeline for estimating cell type proportions per spot with DestVI:

```python
def deconvolve_spatial(
    adata_spatial,
    adata_ref,
    cell_type_key="cell_type",
    n_latent=20,
    max_epochs_ref=200,
    max_epochs_spatial=500
):
```

`adata_spatial` is the spatial transcriptomics AnnData, and `adata_ref` is a single-cell reference with cell type annotations. `cell_type_key` names the column in `adata_ref.obs` that holds the labels, defaulting to `"cell_type"`. `n_latent` sets the latent dimensions (20), `max_epochs_ref` the training epochs for the reference model (200), and `max_epochs_spatial` the epochs for the spatial model (500).